# Questions and Answers: One-to-One DMs with Claude Tag

Claude Tag is Claude working in a Slack workspace. A one-to-one DM with Claude differs from a channel in several ways.

**Whose account does a DM use?**
It uses your own claude.ai account and your own connectors instead of the organization's account. That makes it the place for personal tasks, such as pulling your afternoon meetings from your calendar and drafting a prep note for each.

**Do I have to type `@Claude` there?**
No. Every message in a one-to-one DM reaches Claude without a mention. The same holds for replies in a thread Claude has already joined. In a channel, the mention is what guarantees a response.

**How do I stop Claude mid-task?**
The **Stop** control belongs to channel threads, where it sits on the working indicator at the bottom of the thread. A DM shows an "is thinking…" line, which has no **Stop** button.

**Why is there no Configure link under the reply?**
The footer under each reply names the model that handled it. In a channel, that footer also carries a **Configure** link for tailoring how Claude works in that channel. Replies in DMs have no such link, and neither do replies in org-shared channels. You can choose a different model yourself, while admins set the default model for each channel.

**What does "I couldn't find a Claude Code environment for your account" mean?**
Claude couldn't resolve an environment for the DM, which runs on your account rather than the organization's. Mentioning Claude again is the first thing to try.